Grace, a policy researcher, converted her former shared project into saved instructions for summarizing public comments. She can't tell whether Claude picks them up when someone simply asks for a summary.

Her saved instructions are a skill, which teaches Claude one task, and Claude Desktop connected to Claude for Government gives her a way to check. When Claude wrote the skill from the project, it also suggested test requests. Grace starts a new conversation outside the project and sends one of them. She then looks for the skill's name in the steps of the reply, expanding the steps if they are collapsed.

If the name isn't there, the thing to change is the skill's description. She makes it more specific and tries again. A skill applies only when a task matches it or when the user selects it.